**`canUseTool` / `can_use_tool` (Claude Agent SDK)**

`canUseTool` is a TypeScript option of the Claude Agent SDK, and `can_use_tool` is its Python counterpart. The option takes an approval callback for tool calls, written by the application's developer, and that callback is how the application handles tool approval requests. Like every field of `Options` and `ClaudeAgentOptions`, it is optional. It differs from `allowedTools` / `allowed_tools`, which holds a list of pre-approved tools rather than a callback.